**Q: My prototype answers Claude's `navigate` calls with a line of text and nothing else. What should a real implementation add?**

Add a `browser_state` block. For the browser use toolset (`browser_toolset_20260801`), a real executor, meaning the code that drives the browser and produces tool results, includes this block in the results of navigation and tab-management calls. It reports tab state to Claude. A `navigate` result's `content` can look like this:

```json
[
  { "type": "text", "text": "Navigated to https://example.com/docs" },
  {
    "type": "browser_state",
    "tabs": [
      {
        "tab_id": "tab-1",
        "title": "Documentation",
        "url": "https://example.com/docs",
        "active": true
      }
    ]
  }
]
```

The `content` is a list of blocks here instead of a string. The tab entry gives the ID, title and URL of the tab that loaded, and marks it active.